**Create Skill on Claude Platform on AWS**

Claude Platform on AWS serves the Create Skill endpoint at `https://aws-external-anthropic.$AWS_REGION.api.aws/v1/skills`. The request is a multipart POST that sends the Skill's files in `files[]`. It carries `anthropic-version: 2026-10-21`, authenticates with `Authorization: Bearer $ANTHROPIC_AWS_API_KEY`, and names the workspace with `anthropic-workspace-id: $ANTHROPIC_AWS_WORKSPACE_ID`.

```bash
curl https://aws-external-anthropic.$AWS_REGION.api.aws/v1/skills \
    -H 'Content-Type: multipart/form-data' \
    -H 'anthropic-version: 2026-10-21' \
    -H "Authorization: Bearer $ANTHROPIC_AWS_API_KEY" \
    -H "anthropic-workspace-id: $ANTHROPIC_AWS_WORKSPACE_ID" \
    -F 'files[]=@/path/to/file'
```